**Deny rules only hide the Claude Code Remote tools. Can I keep the server from connecting in the first place?**

Yes, use `deniedMcpServers` instead of permission deny rules. Claude Code Remote is the MCP server that Anthropic's control plane attaches to Claude Code cloud sessions, including those in self-hosted environments (public beta on Team and Enterprise plans). A deny rule under `permissions` removes its tools, whereas a `serverName` entry under `deniedMcpServers` blocks the connection itself. The server may be registered under any of three names, so add an entry for each, written without the `mcp__` prefix that permission rules use:

- `Claude_Code_Remote`
- `claude-code-remote`
- `bf7c680d-5fdc-5ef4-b4a0-abadb619bf0a`